**Q: I assumed that changing the app version on a Zoom Rooms device would be a PATCH on the device itself. Is that how it works?**

No. The Zoom Rooms API uses `PUT` on a dedicated `app_version` path beneath the device:

```http
PUT https://api.zoom.us/v2/rooms/{roomId}/devices/{deviceId}/app_version
```

The operation ID is `changeZoomRoomsAppVersion`, and its summary is "Change Zoom Rooms app version". According to `rooms.md`, the Rooms endpoint inventory in the Zoom plugin of the anthropics/knowledge-work-plugins repository, the only method listed for the bare path `/rooms/{roomId}/devices/{deviceId}` is `DELETE`, which removes a Zoom Room user device (`deleteDevice`). Changing the app version and deleting a device are the two operations grouped under Zoom Rooms Devices.